**Latency from dependent tool calls, and the feature that addresses it**

Some agent tasks form a chain: get the list of team members, use it to fetch each person's expenses, then look up custom budgets for anyone above the standard limit. With traditional tool calling on the Claude API, the links of that chain are sequential round trips through the model. Every trip adds latency, and all returned data flows through the model's context. Moving the work into code that Claude writes and runs in the code execution environment is the aim of Programmatic Tool Calling (PTC), which requires the beta messages API.